An observability engineer wants a chart of which teams actually have Claude look things up in Outlook and Teams. So far he has relied on a monthly survey that few people answer.

Claude Desktop on 3P already records this for the local Microsoft 365 connector, its built-in server that calls Microsoft Graph from each device. Every approved tool call becomes a `builtin_m365_call` event that identifies the user, and the app sends it to the organization's OTLP collector under the `service.name` value `claude-desktop`.

Two steps make the events arrive. First, he sets `otlpDesktopLogLevel` to `info` or `debug`, since the default of `error` does not deliver them. Second, in the collector he keeps the log records whose body is `builtin_m365_call`.